To be cached, a prompt has to reach a certain length, and that threshold dropped to 1,024 tokens with the release of Anthropic's Claude Opus 4.8. Because the minimum went down, shorter prompts than before can qualify for caching on this model. Anthropic's changelog entry for Claude Opus 4.8 words the change this way: "The minimum cacheable prompt length drops to 1,024 tokens."